# Decision record: credentials for a Python serverless function calling Claude Platform on AWS

**Context.** A scheduler process has AWS credentials. A separate serverless function, written in Python, makes the API calls and must be handed a credential.

**Options.**

- *A long-lived key from the AWS Console.* Rejected, since short-term API keys exist for handing a credential to a separate process such as a serverless function, an LLM gateway, or a bearer-only tool.
- *The function mints its own token.* Rejected, because any process that can generate a token holds SigV4 credentials already and would usually be simpler with SigV4 signing.
- *The scheduler mints a short-term key and passes it along.* Accepted.

**Implementation.** The scheduler generates the token:

```python
from token_generator_for_aws_external_anthropic import TokenGenerator

token = TokenGenerator(region="us-west-2").get_token()
```

The function installs the beta SDK client with `pip install -U "anthropic[aws]"` and uses the token it receives exactly as it would a Console-generated key:

```python
from anthropic import AnthropicAWS

client = AnthropicAWS(api_key=token, aws_region="us-west-2")
```

**Consequences.**

1. The scheduler's principal carries the IAM grants, because its credentials generate the token. It needs `aws-external-anthropic:CallWithBearerToken` in addition to everything a SigV4 caller needs, including `sts:GetWebIdentityToken` and `sts:TagGetWebIdentityToken`.
2. Renewal is our job. The SDK performs no automatic refresh, so an expired token means the scheduler generates a new one and the function constructs a new client.
3. Developers on Homebrew Python or another externally managed environment may see pip stop with the PEP 668 `externally-managed-environment` error. They run `python3 -m venv .venv && source .venv/bin/activate` before installing.